The "Share" menu of a shared chat in a Claude project, on Team and Enterprise plans, handles both updating and unsharing. A shared chat is a snapshot of the messages sent before sharing. Clicking "Update" next to "New messages since last shared" adds newer messages to that snapshot. Opening the visibility dropdown and changing the chat from "Shared" to "Private" unshares it and disables the direct link.